For a monthly review, a marina management company wants a printout of all service keys available to Claude in Slack. The developer has begun writing page-by-page fetch logic in Python, worried that a long list would be cut short.

The Python SDK for the Claude Tag API (beta, Claude Enterprise organizations only) handles paging. The keys are credentials on a Claude Tag Bundle, and iterating over the list fetches further pages as needed, newest credential first:

```python
client = anthropic.Anthropic()
creds = client.beta.organization.claude_tag.bundles.credentials

for credential in creds.list("capp_011CZkZjLP1cWxj5EtMmdgbq"):
    print(credential.id, credential.display_name)

one = creds.retrieve(
    "apc_01SvpyRQK3nN6eH9uhRA7n1q",
    bundle_id="capp_011CZkZjLP1cWxj5EtMmdgbq",
)
```

`list` takes the Bundle's `capp_` ID and serves both for audits and for finding a credential's ID. `retrieve` takes that `apc_` ID plus `bundle_id` and returns the single credential. Both are reads, so the Enterprise Admin API key in `ANTHROPIC_API_KEY` needs `read:claude_tag`.